Changing which workspaces a Claude API telemetry destination covers, switching its state, or altering its settings is done with the beta "Update a Telemetry Destination" operation, which uses the POST method:

```
POST /v1/organizations/telemetry_destinations/{destination_id}
```

Getting rid of the OpenTelemetry destination is a separate operation, "Delete a Telemetry Destination", and it deletes the destination's workspace list as well. It keeps the same path and changes the method:

```
DELETE /v1/organizations/telemetry_destinations/{destination_id}
```